**Parentheses or not: `fetch_entra_token_via_federation()`?**

*Junior dev on AKS. Do I call my token function or pass it to the Anthropic Python SDK?*

Pass the function itself, without parentheses:

```python
identity_token_provider=fetch_entra_token_via_federation
```

In the Python AKS sample, this function reads the file at `AZURE_FEDERATED_TOKEN_FILE` and requests a Microsoft Entra token every time it runs. Where the identity token option takes a provider, the SDK calls it again for each refresh of the Claude API access token.

Other SDK languages name the option differently: `identityTokenProvider` in TypeScript, `identityProvider` in PHP, `IdentityTokenProvider` in C#, `option.WithFederationTokenProvider()` in Go, `IdentityTokenConfig` in Java, and `.identity_token()` in Rust.